### Reviewing a skill's versions and content

*A teammate reviews skills before release on Claude Platform on AWS. She must open a skill, see its versions and read a version's content. How many IAM actions is that, and could she then author new skills?*

It is one action, `aws-external-anthropic:GetSkill`, and it authorizes four read routes:

- `GET /v1/skills/{id}`
- `GET /v1/skills/{id}/versions`
- `GET /v1/skills/{id}/versions/{version}`
- `GET /v1/skills/{id}/versions/{version}/content`

Even the versions listing falls under `GetSkill`, so access to a skill's details comes together with access to its version content. She could not create skills with it: `POST /v1/skills` needs `CreateSkill`. To browse all skills through `GET /v1/skills`, she would also need `ListSkills`.